Forty-five minutes was the length of the guided self-evaluation that one organization made out of a performance review with seven facets, using Claude Cowork. Comparable workflows for vendor reviews and for incident response followed the first one. Anthropic attributed this work to Jamf when it described customer uses of Cowork on April 9, 2026.